Seasonal staff at a theme park rotate among shared kiosks, and one supervisor can't remember which machines she left logged in to Claude. The developer of the park's staff portal wants a button that clears her logins while leaving her account in place.

On November 5, 2026, the Admin API gained a beta capability for this: signing a member of a Claude Enterprise (claude.ai) organization out of Claude everywhere. The request was used with a beta header. It did not remove anyone, so the supervisor would stay in the organization and could sign in again. Two limits shape the button's label. It is not an offboarding action, since membership continues. It also did not end everything, so the developer should check what the request leaves in place before promising a total cutoff.